A cancel button in a TypeScript app built on Claude Managed Agents needs a single SDK call to halt the agent:

```ts
await client.beta.sessions.events.send(sessionId, { events: [{ type: 'user.interrupt' }] });
```

Here `sessionId` identifies the running session, and the method is the same one used to send messages. Once the call takes effect, the agent has stopped mid-task and the session is `idle`. A session paused at its budget accepts the request and ignores it. The event being sent is `user.interrupt`.